**Submit for review**, on a Linked billing app's page in the Claude Console, starts publishing (Claude Platform OAuth, beta). Save unsaved changes on the app's tabs first, since the Console won't publish otherwise. The dialog box may show **Prove your domain**: add the TXT record to your DNS, click **Check**, and click **Continue** when the domain reads **Proven**. It may also show **Include your connectors**, where you choose whether to include any, and a checkbox accepting the Linked Billing Beta Terms, labeled Linked Billing Terms there. Finish by clicking **Submit for review** again.